**Q: New to Claude here. I added a connector for my issue tracker last week. Where do I go to manage it now?**

Every connector you've added to Claude has its own page. Go to your connectors list at claude.ai/customize/connectors/yours and select the connector. Three things can be done from that page. You can set **Tool permissions**, which control the actions Claude can take in the service. You can select **Disconnect** to sign Claude out of the service. You can also select **Remove** in the three-dot menu to take the connector off your account. On Team and Enterprise plans, removing a connector for the organization is done by an Owner from **Organization settings > Connectors**.